**`claude plugin marketplace remove` in Claude Code**

`claude plugin marketplace remove` is a Claude Code shell command that removes a marketplace's declaration from your settings. A marketplace is a place you install plugins from. The subcommand can be shortened to `rm`.

```bash
claude plugin marketplace remove <name> [options]
```

For `<name>`, pass the marketplace name that `claude plugin marketplace list` shows. The repository, URL or path you originally gave to `add` is not the right argument. Removing a marketplace from the last scope that declares it also uninstalls the plugins you installed from it.